Who handles retries when a Claude Platform workspace's customer-managed key (CMEK) sits in a key management service that has become unreachable? It depends on the API. A Messages API caller receives a 503 error with the code `cmek_key_unreachable` and can retry the request itself. For batched work, the retrying is done on your behalf, and it stops only when the key is available or the batch expires. That automatic behavior belongs to the Message Batches API.